**Where compaction fits in a Rust request's parameters**

Compaction on the Claude API (beta) is configured in Rust as an edit inside the context management setting. Building it goes from the inside out: create the edit, add it to a config, and pass the config to the parameters, which also need `.add_beta("compact-2026-01-12")`.

```rust
.context_management(BetaContextManagementConfig::new().add_edit(BetaCompact20260112Edit::new()))
```

For imports, the Claude API Rust SDK keeps everything in `anthropic::types::beta::messages`: `MessageCreateParams`, `BetaMessageParam`, `BetaContextManagementConfig`, and the edit itself, `BetaCompact20260112Edit`.